**Filter operators in HubSpot CRM search**

The filter operators of HubSpot CRM search (`POST /crm/v3/objects/{type}/search`) are listed below as the hubspot-api skill reference in Anthropic's claude-tag-plugins repository gives them. `BETWEEN` takes `value` plus `highValue`, while `IN` and `NOT_IN` take `values: [...]`. `CONTAINS_TOKEN` matches whole words and allows `*` as a prefix or suffix wildcard. Date values are written in ISO-8601 or as epoch milliseconds.

```
EQ  NEQ  LT  LTE  GT  GTE  BETWEEN  IN  NOT_IN
HAS_PROPERTY  NOT_HAS_PROPERTY  CONTAINS_TOKEN  NOT_CONTAINS_TOKEN
```